The test suite for `merchant_agent_sdk`, the merchant agent's Claude Agent SDK runtime in anthropics/commerce-agents, runs without credentials because it calls the registered tools in-process using a scripted client.

```bash
pytest merchant-agent/runtime-agent-sdk/tests
```

It also checks two correspondences: the registered tool surface against `merchant_agent.tools.registry`, and the subagent's tools against `ANALYSIS_READ_TOOLS`. According to the package README, these checks mean the package cannot drift behind the core.